**Could I tell the advisor's cache to end right after my system prompt? I place markers by hand everywhere else.**

The advisor tool's `caching` parameter gives you no such control. On content blocks, `cache_control` acts as a breakpoint marker, and you decide where it goes. The `caching` object on the advisor tool (beta, Messages API) marks no position at all. It is a switch: setting it turns prompt caching on for the transcript that the advisor model reads, and `null` leaves it off.

```json
{"caching": {"type": "ephemeral", "ttl": "5m"}}
```

With caching on, the server decides where the cache boundaries fall. What you can pick is the `ttl`, either `"5m"` or `"1h"`.